**Troubleshooting: XML parsing errors during the Cookbook RAG end-to-end evaluation**

*Symptom.* While the end-to-end evaluation from the Claude Cookbook guide "Retrieval augmented generation" (July 2, 2024) is running, a line like this appears among the progress output:

```
ERROR:root:XML parsing error: mismatched tag: line 9, column 182
```

*Background.* This evaluation asks a judge model to compare each Generated Answer from the Retrieval Augmented Generation (RAG) pipeline with a reference Correct Answer. The judge responds in XML, placing an `<explanation>` and a true-or-false `<is_correct>` value inside a `<content>` element.

*Did the run stop?* It did not stop in the recorded run, where Claude 3 Haiku produced answers and Claude 3.5 Sonnet served as judge. The error showed up occasionally, and the loop went on to the next question. Shortly after the error above, the log printed its usual running score:

```
Processed 20/100 questions. Current Accuracy: 0.7000
```

*Is the pace normal?* The full set holds 100 questions, and the recorded run spent roughly 5 to 6 seconds on each. The evaluations are meant to mirror a production evaluation system, so they can take a while.

*Related issues.* Running the evaluations in full may hit rate limits, depending on usage tier. A developer who wants to conserve tokens can skip the full end-to-end evaluation. Scores that differ from the published ones are expected when current models replace Claude 3 Haiku and Claude 3.5 Sonnet.